The ux-copy skill in Anthropic's Design plugin gives one-line guidance for three kinds of interface text. Tooltips should be concise, helpful and never obvious. Loading states should set expectations and reduce anxiety. Onboarding copy should use progressive disclosure, which the skill pairs with presenting one concept at a time.